# From one breakpoint to four: a caching roadmap for a growing assistant

This roadmap follows a help-desk assistant on the Claude Messages API through three stages of prompt caching, the feature that reuses an already processed prompt prefix. Every active Claude model supports it.

**Stage 1: plain chat.** The request body gets `"cache_control": {"type": "ephemeral"}` at its top level. This is automatic caching, the easiest way to begin.

**Stage 2: retrieved articles arrive.** The system instructions rarely change, while the retrieval (RAG) context is rebuilt daily. Sections that update at different frequencies justify explicit breakpoints, which are `cache_control` markers on individual blocks:

```python
system=[
    {"type": "text", "text": instructions, "cache_control": {"type": "ephemeral"}},
    {"type": "text", "text": articles, "cache_control": {"type": "ephemeral"}},
]
```

Only two other situations call for more than one breakpoint. One is a conversation that pushes the breakpoint 20 or more blocks past the last cache write, leaving the earlier entry outside the lookback window. The other is a need for explicit control over cached content to optimize cost.

**Stage 3: tools and long sessions.** The prompt now uses the maximum of 4 breakpoints: the last tool definition, the reusable instructions, the RAG context and the final user message of the conversation history. This layout fits RAG applications with large document contexts, agents with multiple tools, long-running conversations that must keep context, and applications that tune prompt parts independently.

**Cautions for stage 3.**

- Tool use and vision both work with caching, but modifying tool use settings, or changing whether the prompt has images, breaks the cache.
- On models with preserved thinking, editing earlier content can return a 400 error when the request sends thinking blocks back. Mid-conversation changes on those models go in a new message.